A game developer automates as much of his studio's routine as he can. He assumes that once his AI agent is linked to a timestamping service, the agent can take care of everything, including setting up the account.

With spArxx.io, the blockchain timestamping connector in the Claude marketplace, that assumption is wrong on one point. Connecting gives the AI access to the tools, but a human still provisions the account behind the connection.

spArxx.io says this is deliberate, "since this registration only means something with a human behind it." The service is built for human creators, and spArxx.io says that this shows in how it is provisioned and not just in its purpose. The developer therefore provisions the account himself. His agent can then use the connector to register timestamps, check the balance, retrieve receipts and verify blockchain anchors.